**Q: I'm sizing a self-hosted Agent Proxy deployment. How many concurrent connections does it handle, and does a memory limit change that?**

Claude Code's self-hosted Agent Proxy serves at most 1024 connections at once. A memory limit can lower that number. `GOMEMLIMIT` is the environment variable for the memory limit of the proxy's runtime, and it has no default. When it's set, the proxy serves at most one connection for each 4 MiB of the limit.

```bash
export GOMEMLIMIT=2GiB
```

With this value, 2 GiB divided by 4 MiB gives at most 512 connections. A limit of 4 GiB works out to 1024, which matches the overall maximum, so a larger limit doesn't allow more connections than that.